Engagement census results for a Claude app's prompt tend to be mixed rather than uniform. The census counts, in existing transcripts, the artifacts that each scaffold instruction demands. In one measured case, a forced-reasoning ritual (an instruction requiring reasoning blocks) counted zero everywhere, while an instruction to write a plan file was engaged in 17 of 20 runs. Each instruction therefore needs its own count. These numbers describe one measurement, so repeat the census on your own transcripts.